With the new credential already on disk, an aquarium's developer wants to try it while the existing container stays up for the animal-care assistant.

The Docker Compose procedure for replacing a Claude Enterprise MCP tunnel's connect token handles this by starting a second tunnel client, which reads the new token from `data/connect-token`. In the deployment directory, and in the shell used for the other steps, run:

```bash
OLD=$(docker compose ps -aq tunnel-client)
docker compose up -d --no-deps --no-recreate --scale tunnel-client=2 tunnel-client
NEW=$(docker compose ps -aq tunnel-client | grep -v "$OLD")
```

The first line saves the existing container's ID before anything changes. The second scales the `tunnel-client` service to two. The third captures the ID that isn't the old one. The next step uses both variables to check the new client's log and remove the old client. The tunnel must be below its tunnel client limit beforehand.